Every client that connects to Owen's weather server asks for its tools again and again, although he rarely changes them. He has been emailing client authors to suggest that they hold on to the answer for an hour.

The Model Context Protocol (MCP) 2026-07-28 schema lets the server say this in the reply. `ListToolsResult`, the result of `tools/list`, has a required numeric field called `ttlMs`. It is a hint from the server indicating how long, in milliseconds, the client MAY cache the response before re-fetching. Its semantics are analogous to max-age in the HTTP `Cache-Control` header.

For one hour, Owen sends:

```json
"ttlMs": 3600000
```

The unit matters, since a value of 3600 would mean 3.6 seconds. Caching is permitted and not mandatory, so some clients may still ask sooner.